Every uploaded video in a subtitle-timing service gets its own agent run. Out of habit, the developer wrote a cleanup script that wipes temporary files so that one job cannot trip over another's leftovers. They also want all jobs to follow one evolving set of style notes.

In a Claude Managed Agents (beta) cloud environment, each session receives its own isolated Linux container, and sessions do not share filesystem state. Files left by one video's job are therefore not visible to the next, which removes the reason for the script. The same isolation means that style notes written to disk will not reach later jobs. For those, the fit is a memory store: every session that attaches the same memory store shares it. Attach it only to sessions meant to share its contents, since it is the exception to the isolation.